**Default model availability of `TodoWrite` and the Task tools**

`TodoWrite`, `TaskCreate`, `TaskGet`, `TaskUpdate` and `TaskList` are the task-tracking tools in Claude Code. They are available by default only on Claude Opus 4.7, Claude Sonnet 4.6, Claude Haiku 4.5 and earlier models. Every other model goes without them unless you opt in, and that includes model IDs that Claude Code doesn't recognize. This default set applies in Claude Code v2.1.268 and later, which the TypeScript Agent SDK bundles from v0.3.268.